**Q: What should I have ready before running `/law-student:exam-forecast`? I'd like to know what it will ask me up front.**

The intake step of the exam-forecast skill, in Anthropic's claude-for-legal law-student plugin, covers five questions. It asks which class is being forecast and how many past exams from that professor are available. It asks whether those exams come from the same course or from different courses by the same professor. It checks whether any are take-home, open-book or otherwise different-format variants compared with the typical format for your upcoming exam. Finally, it asks for the syllabus for your current class. A count below 3 exams is flagged as a thin sample.